Approved, declined or revoked: these are the three outcomes a Zoom Meeting SDK app can be told about after asking to control a remote participant's camera. Approval, reported as `CameraControlRequestResult_Approve`, lets the app start controlling the camera. A refusal arrives as `CameraControlRequestResult_Decline`. Having its control taken away arrives as `CameraControlRequestResult_Revoke`. The Zoom plugin's `video-advanced.md` guide shows that each value is delivered, along with the user's ID, to an event handler derived from `IMeetingVideoCtrlEvent`, in the callback named `onCameraControlRequestResult`.

```cpp
void onCameraControlRequestResult(
    unsigned int userId,
    CameraControlRequestResult result) override
```